The **Environment** field in the Claude Console's Create session dialog box shows a warning beneath it when the selected Claude Managed Agents environment blocks MCP servers. With no warning, leave the environment as it is. With one, click **Edit environment**, which opens a new browser tab. Under **Networking**, add the tunneled server's host, such as `wiki.abcd1234.tunnel.anthropic.com`, to **Allowed hosts**, leave **Allow MCP servers** unchecked as recommended, and click **Save**. MCP tunnels on Claude Platform are in research preview.